**Can both of our older Opus workloads move to the same model?**

*We have a batch job on Claude Opus 4.5 and a latency-sensitive service on Claude Opus 4.8 with fast mode. I'd love to evaluate one replacement instead of two.*

Claude Opus 5.5 was the named target for both. When Claude Opus 4.5 was deprecated on November 23, 2026, with retirement on the Claude API scheduled for January 22, 2027, Opus 5.5 was the recommended migration. When fast mode was removed for Claude Opus 4.8 on November 30, 2026, moving to Opus 5.5 and keeping `speed: "fast"` was the way to continue using fast mode. The Opus 4.8 service had an alternative: stay on that model and drop `speed`. For Opus 4.5 dates outside the Claude API, check Model deprecations.